A developer building a garden-planning assistant runs its sandbox on a company machine. After wiping the sandbox's folders at the end of a test, she assumes the conversation record vanished with them, and she writes that down in her architecture notes.

That assumption is wrong for Claude Managed Agents (beta). A session is a stateful resource, and its transcript persists until you delete it. To get rid of test transcripts, she has to delete them. Her notes should also record the data-handling status: Managed Agents, including memory stores (persistent memories mounted as files) in self-hosted sandboxes, is not eligible for zero data retention (ZDR). The one exception is self-hosted Managed Agents under Legacy ZDR. Outside that exception, hosting the sandbox yourself doesn't make the feature ZDR eligible. The status applies to the `/v1/agents`, `/v1/sessions` and `/v1/environments` endpoints.